`compaction={"type": "summarize"}` is the Python SDK argument that turns a `client.beta.messages.create` call into an on-demand compaction request, which returns a conversation summary from the Claude API. The feature is in beta, so `betas` lists `compact-2026-09-04`. The history can be annotated with `BetaMessageParam` from `anthropic.types.beta`.

```python
import anthropic
from anthropic.types.beta import BetaMessageParam

client = anthropic.Anthropic()

history: list[BetaMessageParam] = [
    {"role": "user", "content": "Help me outline a trip to Lisbon."},
    {"role": "assistant", "content": "Start with dates, lodging, and neighborhoods."},
    {"role": "user", "content": "Suggest neighborhoods."},
]

response = client.beta.messages.create(
    model="claude-opus-5-6",
    max_tokens=16000,
    betas=["compact-2026-09-04"],
    messages=history,
    compaction={"type": "summarize"},
)
```